**Is scripting the removal of organization admins supported for Claude Console orgs, or is that off limits to the Admin API?**

It's supported. In a Claude Console organization, the Admin API can remove an organization admin as long as you call it with the right credential. One exception matters for your script: in a few organizations, the removal request returns a 400 error with any credential, so swapping credentials won't fix it there. Check the response of every removal request, because a failed request leaves the admin's access in place. This answer applies only to Claude Console organizations. In a Claude Enterprise organization, admins can't be removed through the API and are removed in claude.ai organization settings.